The list-submissions skill in Form Creator, a Jotform plugin listed in the Claude marketplace, shows the responses that a form received. Examples in its description are the latest entries or the ones from a date range. It is meant for cases in which the user wants to see or read individual submissions.